`baa_confirmation_required` can be returned by the Admin API request that creates an Enterprise Frontier Safeguards (EFS) workspace on Claude Platform. When it is, create the workspace in the Claude Console instead. A second case also calls for the Console from the start: needing approval of a user profile for your whole application, which the Console can request. Outside these two cases, the Admin API can create the workspace.